Ticket holders at a regional theater chat with a box-office assistant that runs on Claude Sonnet 4.6. A volunteer board member saw the word "legacy" beside the model's name and emailed the developer, worried that the assistant would stop answering in the middle of the season.

Legacy does not mean switched off. Claude Sonnet 4.6 was released on February 17, 2026, and its status is "Active (legacy)", so requests to `claude-sonnet-4-6` are still served. Its retirement will come no sooner than February 17, 2027. That date is the earliest possible one, not a scheduled shutdown day.

The developer can reassure the board and still schedule work: Anthropic suggests that Sonnet 4.6 users consider migrating to Claude Sonnet 5.6, the current Sonnet model, and publishes a migration guide describing what changes between the two.